**A week of daily usage for one model and one tier**

Seven daily time buckets, each limited to `claude-sonnet-5-5` on the standard service tier, can come from a single call to Anthropic's Admin API made with an Admin API key. The range is set by `starting_at` and `ending_at`, timestamps seven days apart in the form `%Y-%m-%dT%H:%M:%SZ`. Setting `bucket_width` to `"1d"` splits that range by day, while `"models[]": ["claude-sonnet-5-5"]` and `"service_tiers[]": ["standard"]` narrow what gets counted. All five parameters travel together to the `usage_report/messages` endpoint, and the seven buckets arrive in the `data` list, as the Claude Cookbook's Python usage and cost guide demonstrates.